**Summary timing in streams: Claude Opus 5.6 and Claude Sonnet 5.6**

Summary timing on these two models is fixed: in a Claude API stream, each thinking summary arrives after the reasoning has ended, and no request setting changes it. The right response to the delay is to keep the stream open. Should the stream time out while Claude thinks, there are two remedies for the client or proxy involved. Reset its timer on every event, or give it a longer timeout.